`--accept-command <sha256>` on `claude plugin install` (Claude Code v2.1.271 or later) approves a marketplace-declared install command by the hash that an earlier `--json` run reported. The approval covers exactly one combination: that command, that plugin and that marketplace catalog. If any of the three has changed since the command was displayed, Claude Code doesn't accept the hash and shows the command again. Changes fetched by the run's own marketplace refresh count as well.